**Tracing an eval's total back to its assumptions**

A reviewer who doubts a projected eval cost for a Claude app should be able to find the weak assumption. That is possible when the estimate states how many cases the pilot (trial run) covered, the median input and output tokens with their range, and the model's input and output prices in $/MTok. Those yield a per-case cost C with a low and a high value. The final line adds a dollar range and the expected minutes to the product `N cases × R reps × C`, where R is repetitions per case.